A credit analyst profiling a company finds that one line item didn't come back from the data provider. She suspects an AI assistant could supply a plausible figure from memory and asks whether it will.

Under the S&P Global tear-sheet skill, published in Anthropic's anthropics/financial-services repository, it must not. The skill has ten Data Integrity Rules that override everything else in it, and the first two cover her case.

Rule 1 makes S&P Global tools the only source for financial data. Claude is told not to fill gaps with training knowledge, because that knowledge may be stale or wrong.

Rule 2 says to label what can't be found. Claude writes "N/A" or "Not disclosed" rather than omitting a row silently, so the analyst sees the line item on the page with its gap marked.